Removing a single file for good through Anthropic's Compliance API, which is part of the Claude API, takes one HTTP request. Once that request succeeds, the deletion is permanent and there is no undoing it. The operation that does this is called Delete file, and it uses the `DELETE` method on the path `/v1/compliance/apps/chats/files/{claude_file_id}`.